**Q: I'm wiring up an orchestration layer around a managed agent that uses the xlsx-author skill. Where does the workbook land, and how do I find it?**

The xlsx-author skill, part of the earnings-reviewer plugin in Anthropic's financial-services repository, defines an output contract with three parts. Claude is told to write the workbook to `./out/<name>.xlsx`, to create the `./out/` directory if it does not already exist, and to return the relative path in its final message so that the orchestration layer can collect the file. Your code should therefore read the path from the agent's final message. In the skill's own example, the workbook is saved like this:

```python
wb.save("./out/model.xlsx")
```

For that example, the path to return would be `./out/model.xlsx`.